**`cursor_position` and `BetaComputerCursorPositionToolUseBlock`**

`cursor_position` is a tool in the computer toolset of the Claude beta Messages API that gets the current (x, y) pixel coordinate of the cursor. A call to it appears as a `BetaComputerCursorPositionToolUseBlock`, which has `type: "tool_use"`, an `id`, an `input`, `name: "cursor_position"` and `toolset_name: "computer"`.

```
BetaComputerCursorPositionToolUseBlock
  type: "tool_use"
  id: string
  input: BetaComputerCursorPositionInput
  name: "cursor_position"
  toolset_name: "computer"
  caller: optional BetaToolUseCaller
```